**How an LLM judge grades RAG answers in the Claude Cookbook**

Retrieval augmented generation (RAG) lets Claude answer from a knowledge base. One way to measure such a system end to end is to have a second model, the judge, grade what the first one writes. The Claude Cookbook guide "Retrieval augmented generation", published July 2, 2024, works this way. Its recorded run used Claude 3 Haiku to generate answers and Claude 3.5 Sonnet to judge them.

For each question, the judge compares the generated answer with a reference called the "Correct Answer". It replies with reasoning and a true/false verdict in this shape:

```xml
<content>
<explanation>...</explanation>
<is_correct>false</is_correct>
</content>
```

Claude 3.5 Sonnet graded substance in that run. Different phrasing generally passed, but leaving out a critical part of the reference failed an answer even when everything else in it was accurate. Two verdicts show the pattern.

The first concerned streaming from the Claude API, where deltas are incremental updates to content. The generated answer rightly said that text deltas hold direct text updates and that `tool_use` deltas hold partial JSON strings. It omitted that `tool_use` events may arrive with delays between them, since the model emits one complete key-value pair at a time. The judge returned `false`.

The second concerned Voyage AI's voyage-code-2 model. The answer named the model and its 17% performance improvement, but it skipped the state-of-the-art results on general-purpose corpora, and that gap made it incorrect. The judge also noted a smaller error: the phrase "Anthropic's Voyage AI" is wrong, because Voyage AI is a separate entity.